Halfway through saving a marathon coding session from end to beginning, an animation studio's sync tool stops with a 400. Its generic retry loop tries again and fails the same way. Several hundred recent messages are already on disk.

The response came from the Compliance API's messages endpoint for local sessions (those that run on users' machines), with `error.details.error_code` set to `transcript_page_read_limit_exceeded`. After an `order=desc` request, retrying will not help. The tool should restart the walk, meaning one pass through the session's pages, oldest first and without `page`:

```text
GET /v1/compliance/apps/sessions/local/{session_id}/messages?order=asc
```

Omitting `order` works too. The tool follows `next_page` until it is `null`, using a request timeout of at least 5 minutes. The saved messages keep the same `id` in the new walk, so it deduplicates on `id`. If an oldest-first request returns the same code, that request is not retried either.